The `try`/`except` pattern in the Anthropic Python SDK keeps stop reasons apart from failed Claude Messages API requests. The `try` block makes the call and reads `response.stop_reason`, where `"max_tokens"` indicates truncated output. The `except anthropic.APIStatusError` block matches on `e.status_code`: 429 is an exceeded rate limit and 500 is a server error.

```python
client = anthropic.Anthropic()

try:
    response = client.messages.create(
        model="claude-opus-5-6",
        max_tokens=1024,
        messages=[{"role": "user", "content": "Summarize the water cycle."}],
    )
    if response.stop_reason == "max_tokens":
        print("Response was truncated")
except anthropic.APIStatusError as e:
    match e.status_code:
        case 429:
            print("Rate limit exceeded")
        case 500:
            print("Server error")
```